**Add-on code that the folder limits don't cover**

Fatima administers workstations at a game studio. She has set folder and network limits in Claude Desktop on third-party (3P), and then she learns that several developers load their own add-on code into Code, the app's embedded Claude Code interface. She assumed that her limits contained it.

What the developers load are mods. Users can load their own mods in Code, and a mod is code that runs outside the sandbox. The sandbox is how the folder and network limits reach shell commands, so it isn't the control for mods.

Fatima should review what a mod can do without approval. If she doesn't want developers running their own, she can, as an administrator, stop user-installed mods from loading. Hooks and local MCP servers also run outside the sandbox, so she should limit which of those run as well.